A commerce agent's run is scored from a recording of it: the transcript, tool calls and results, `ui` events and payloads, timings per turn, and the final cart and memory or change ledger. In the runner that the commerce-builder command `/author-commerce-evals` builds, the live executor captures all of this as a JSON outcome, starting every case on a new agent, backend and memory store. It executes cases concurrently, using client retries with backoff, and allows multiple trials per case judged against a pass threshold. Existing recordings survive a run that errors. For injection tests, the hostile listing is placed in an eval-time backend or overlay.